**Can I just change the model string in the Cookbook's agentic search harness and expect to hit that model's published BrowseComp score?**

Changing the model name alone isn't enough. The Claude Cookbook's Python harness for the Messages API runs `claude-sonnet-5-5` and is set up to match the system-card configuration, with `"effort": "max"` in `output_config` and a compaction trigger of 200,000 input tokens.

To reproduce a different Claude model's score, look up two values in that model's model card: the effort tier, which tells Claude how hard to work, and the compaction trigger, the input-token threshold at which server-side compaction (beta `compact-2026-01-12`) summarizes the history. Model card numbers are reported at the model's highest effort tier, so choose that tier for whichever model you test.